A release engineer has a nightly job that calls `claude -p` in a checked-out repository. On an older Claude Code version, the repository's MCP server got its generated auth headers without anyone approving anything. After an upgrade, the header script stopped running.

The script is a `headersHelper`, a shell command Claude Code runs to produce headers for an MCP server, and the trust rule for it changed in v2.1.238. Before that version, a `claude -p` or SDK session ran the helpers of project `.mcp.json` and local-scope servers without checking trust, and an interactive session ran them once a parent folder was trusted.

From v2.1.238, the project directory that declares the server must itself be trusted. The engineer can accept the trust dialog for that directory, or set `projects["<path>"].hasTrustDialogAccepted` to `true` in `~/.claude.json`, where `<path>` is the folder Claude Code keys the trust on.